**Q: My logs show Claude calling my upload tool twice for a single PDF. Is that a retry bug?**

No, two calls is how uploads work under the experimental MCP extension File Uploads and Downloads (`io.modelcontextprotocol/files`), which Claude uses with remote MCP connectors added from the Connectors Directory. The file's bytes travel to your storage between the calls:

1. Claude calls the tool with the file's name, type, size, and digest.
2. Your server answers with an upload target, an object that says where to send that file.
3. Anthropic's servers send the bytes to the target.
4. Claude calls the tool again with the same arguments, and your server runs the tool.

So the first call only arranges the transfer, and the real work belongs in the second. Expect breaking changes while the extension is experimental.